**Which variables each provider needs for Claude Code in GitLab**

The provider you choose decides which variables a Claude Code job in GitLab CI/CD needs. The integration is in beta and supports three providers. Amazon Bedrock takes provider-specific settings such as `AWS_REGION`. Google Cloud's Agent Platform takes project and region variables, for example `GCP_PROJECT_ID` and `CLOUD_ML_REGION`. Neither cloud provider uses an Anthropic key. Only the third option, the Claude API, requires one, and it is supplied as `ANTHROPIC_API_KEY`.